**Key rotation has to be the cause of `jwt_kid_not_in_jwks`, no? About to dig into our Idira signing keys.**

Rule out a wrong issuer before you get to rotation. When an Idira Secure Workload Access (SWA) workload exchanges its JWT-SVID (its short-lived SPIFFE identity token) for a Claude API access token through Workload Identity Federation, this reason can mean that the federation rule's issuer holds your Kubernetes cluster's issuer URL where the SWA one belongs.

Compare the registered URL with your SWA trust domain's. You get that URL by requesting the trust domain from the Secrets Manager API, reading `jwt.discovery_endpoints.oidc_discovery_url`, and removing `/.well-known/openid-configuration` from the end.

If the rule's issuer already has the right URL, your instinct becomes the next step: investigate key rotation and caching.